Is it allowed to send two user messages in a row? The author of a real-estate listing enrichment agent isn't sure, and so hesitates over where to put a reminder that the model should ask for guidance after its first round of lookups.

The agent uses the advisor tool, a Messages API beta (`advisor-tool-2026-03-01`) in which an executor model consults a higher-intelligence advisor model. The reminder, known as a nudge, belongs in a user message of its own, placed after the message holding the tool results:

```python
NUDGE_TEXT = (
    "You have not consulted the advisor yet. If the task has a non-obvious "
    "design decision or a failure mode you haven't ruled out, call advisor "
    "now before committing to an approach."
)
messages.append({"role": "user", "content": results})     # tool_result blocks
messages.append({"role": "user", "content": NUDGE_TEXT})  # the reminder
```

This Python sequence is valid, since consecutive user messages are accepted. When Anthropic tested Claude Haiku 4.5 and Sonnet executors, they behaved equivalently to a sibling block beside the results. The separate message also stops the reminder from blending into tool output.